**How to work through a Claude rollout in sales with Anthropic's guide**

Anthropic's guide "Building an AI-native revenue organization" gives revenue leaders several tools for deploying Claude across a sales team. One way to use them is in the following order.

1. **Locate your organization.** Start with the guide's maturity model, a description of levels that shows where your organization stands today and what it takes to reach the next level.

2. **Settle the setup decisions before the pilot.** The guide names five of them:
   - owners
   - connectors
   - IT and security
   - success metrics
   - spend visibility

3. **Follow the three phases.** The rollout plan moves from set up to pilot to scale. It comes with the use cases that revenue teams run most, and these are mapped by role, so you can look up the common uses for each job on the team.

4. **Measure the return.** The guide explains how to measure ROI, or return on investment, in three groups. The first is efficiency, the second is expansion and the third is new capabilities.

Timing matters for step 2. Success metrics and spend visibility are listed among the decisions to make before the pilot starts, together with owners, connectors, and IT and security.